To find out which organization an Admin API key belongs to, a Python script can use the ordinary default client of the Claude SDK. That client takes the key from `ANTHROPIC_API_KEY` and reaches the Claude Admin API through its `organization` namespace. The organization's ID and name come back as the `id` and `name` attributes of the object returned by `client.organization.retrieve()`.

```python
# ANTHROPIC_API_KEY holds the Admin API key
client = anthropic.Anthropic()
organization = client.organization.retrieve()
print(organization.name, organization.id)
```